The Today panel of the Operations Command Center dashboard, built by `morning-plant-pulse` in Anthropic's Claude for Manufacturing plugin, follows a fixed order. First come the `safety:` lines and any safety-flagged diagnosis record, then the freshness banner, never a footnote. Today's actions follow, each with issue, impact, next step, owner role, and whether it is a decision, investigation or observation. Next are output against plan, OEE with its three components shown separately, downtime ranked both ways, priced losses, exceptions with a traced reschedule move per significant exception, "Blocked — safety status unknown," the numbered data-problems table with its count, and "Checked, nothing wrong" outside that count.